Client assertions for a Linked billing (beta) OAuth app, the JWTs that prove a request to `auth.claude.com` comes from the app, should have a short lifetime. That lifetime should stay within the issuer's maximum lifetime, which is 1 hour by default. The limit matters because anyone who intercepts a client assertion can use it until it expires.